**Pushing our plugin via Claude Code managed settings, and the marketplace repo is private. Whose credentials get used to pull it?**

The credentials already on each developer's machine. With the Claude Code managed settings route, every machine fetches the marketplace itself, the marketplace being the repository you registered with `extraKnownMarketplaces`. When that is a private Git repository, the fetch relies on the machine's existing Git credentials, so plan for those credentials to have access to the repository. Compare this with the organization settings route on claude.ai, also for Team and Enterprise plans. There, members need no repository access, because organization sync reads the repository through the organization's GitHub or GitLab connection.